**Our test runs leave piles of Claude Managed Agents sessions behind. What calls do I have for finding them and cleaning up?**

Use ListSessions to find them, paging through the results, and then either delete or archive each one. Sessions support both operations, whereas agents can only be archived. The complete set of session endpoints has six entries:

```
GET    /v1/sessions                       ListSessions (paginated)
POST   /v1/sessions                       CreateSession
GET    /v1/sessions/{session_id}          GetSession
POST   /v1/sessions/{session_id}          UpdateSession
DELETE /v1/sessions/{session_id}          DeleteSession
POST   /v1/sessions/{session_id}/archive  ArchiveSession
```

A Go cleanup script would call `client.Beta.Sessions.List` and then `Delete` or `Archive`. The SDK sets the beta header `anthropic-beta: managed-agents-2026-04-01` for you, and direct HTTP calls must send it themselves.